**Claude Models on Google Cloud (Anthropic managed): inference geography**

Claude Models on Google Cloud (Anthropic managed) is one of the inference providers for Claude Desktop on third-party (3P), the deployment mode that routes model requests through a provider you configure. Every workspace on it uses `global` as its default inference geography, and the setting is read-only, so an administrator cannot change it. To select a region for inference, use Google Cloud's Agent Platform.